The director of a small food bank has finished a decision doc on changing distribution days and declined another review. He has leftover background material, expects comments from staff, and thinks some board members will ask how the reasoning took shape.

Anthropic's doc-coauthoring skill, found in the anthropics/skills GitHub repository, ends with tips that match these concerns. When the user does not want a further review, the skill has Claude announce that the document is complete and offer a few final tips. One is to consider linking the co-authoring conversation in an appendix so readers can see how the doc was developed. Another is to use appendices to provide depth without bloating the main doc, which gives the director a place for his background material. The third is to update the doc as feedback is received from real readers.